A data scientist wants to adapt a general model to her company's own records and break results down by city and neighborhood. Nobody on her team has time to run extra servers for training.

Aura Intelligence handled a comparable need in its role mapping project. Anthropic's case study says Amazon Bedrock's model customization and prompt management capabilities were essential to that project. Bedrock allowed Aura to fine-tune foundation models on its proprietary datasets without managing additional machine learning infrastructure. Geography is part of the work, as technical leader Setareh Lotfi described: "We do classifications across locations—from different metropolitans to different zip codes. Tying it down to smaller data subsets for user interaction has been crucial."